A dedicated namespace and one pasted value are what it takes to store a Claude Enterprise MCP tunnel's connect token for a Helm install. The commands below read the token at a prompt, continue only if it isn't empty, and pipe it to `kubectl` as the key `connect-token`. The result is the Secret `tunnel-connect`, confirmed by the output `secret/tunnel-connect created`.

```bash
kubectl create namespace mcp-tunnel
(
  printf 'Connect token: '; read -rs TOKEN; echo
  [ -n "$TOKEN" ] && printf %s "$TOKEN" |
    kubectl -n mcp-tunnel create secret generic tunnel-connect \
      --from-file=connect-token=/dev/stdin
)
```